A startup founder has a research agent running in a container on a cloud machine and is tempted to open its port to the internet so that early users can try it today. The README for `claude_agent_sdk/hosting/` in Anthropic's claude-cookbooks repository warns against that: "Do not expose port 8000 to the internet directly." The research-agent server has no authentication by default. According to the README, it must sit behind a gateway or proxy, a service in front of the container, that does two things. First, it authenticates callers. Second, it only forwards `session_id` values that belong to the authenticated caller, where `session_id` is the identifier in `POST /sessions/{session_id}/messages`. The founder needs both in place, with users reaching the gateway and never port 8000 itself.